# The `if` field on a hook handler

`if` is an optional field on a Claude Code hook handler, the command or other action that runs when a hook matches. It narrows further than the group's `matcher`, which on `PreToolUse` checks the tool name. This rule spawns the handler only for Bash subcommands matching `rm *`:

```json
"if": "Bash(rm *)"
```

A call to `rm -rf /tmp/build` passes the check. A call to `npm test` fails it, so the script never starts and the process spawn overhead is avoided. When `if` is absent, every handler in the matched group runs.